**I've quoted jobs for years and usually work on tightening my numbers. Why does Anthropic's Small Business plugin put so much weight on spelling out assumptions to the customer?**

The discovery extraction reference in the plugin's proposal-builder skill argues that a written, customer-visible assumption with a priced contingency protects margin better than sharper pricing does. Its example is a quote line stating that roof access is assumed to be by existing ladder, with USD 1,800 added if a crane or lift is required. Of that wording, the reference claims: "That sentence has saved more margin than any pricing refinement." The reason it gives is that the wording converts a dispute into a pre-agreed line item. The comparison with pricing refinements is the reference's own assertion.